A roughly 2x faster runtime was what one customer saw from a single agent loop when it evaluated that loop against its multi-agent harness. Latency was also a problem for a company whose customer-facing agent contained a dozen specialist subagents: the delay hurt the user experience, and keeping the agent consistently on-brand was hard. Both cases were reported by Anthropic in Diane Sarkis's October 22, 2026 Claude Platform article, "Building agents: When to fold subagents into your main agent loop."